**Q: I came across something called Daloopa while browsing plugins for Claude. What is it?**

Daloopa is a plugin listed in the Claude marketplace, at claude.com/marketplace/plugins/daloopa. Its listing describes it as "Financial analysis skills powered by Daloopa's institutional-grade data." The phrase "institutional-grade" is the listing's own characterization of the data behind the plugin.

In practice, the plugin is a bundle of named skills, each aimed at one kind of financial analysis. They cover Excel financial models, bull/bear/base case scenarios, capital allocation, industry comp sheets, trading comparables and discounted cash flow valuation. The marketplace page has an "Add to Claude" button, which opens in a new tab.